**I'm building an error map for the Claude Tag call that deletes a Bundle credential. Which specific codes come with a 400?**

Three codes are paired with HTTP status 400 on the Claude API's beta Delete Bundle Credential endpoint (`DELETE /v1/organizations/claude_tag/bundles/{bundle_id}/credentials/{credential_id}`):

- `bundle_attachment_not_supported`
- `bundle_on_call`
- `credential_read_only`

Each appears as the value of `error.details.error_code` in the response body. The last one, `credential_read_only`, means that the credential is read-only and is changed in claude.ai. Leave room in your map for other failures too: the endpoint has further codes under statuses 403 and 409, and it can return the Claude API's general HTTP errors as well.